Visitors to an online property-viewing site see a blank panel while the video call connects, and when joining fails they get no explanation. Leila, the site's developer, wants the page to say what is happening.

Her app joins calls with the `useSession` hook from `@zoom/videosdk-react`, and that hook reports its state through four return values. As the Zoom plugin's React Hooks reference describes them, three are booleans: `isInSession` is true while currently in session, `isLoading` while the join is in progress, and `isError` when an error occurred. The fourth, `error`, holds an Error object if there is one.

```tsx
const { isInSession, isLoading, isError, error } = useSession(topic, token, userName);

if (isLoading) return <div>Joining session...</div>;
if (isError) return <div>Error: {error?.message}</div>;
```

With these checks, Leila's visitors see a joining notice or the error message, and she renders the call itself once `isInSession` is true.